**I know agents and sessions use `retrieve` in the SDK, so I'd guess the GetFile method is `retrieve` too?**

For files the SDK method is `retrieve_metadata`. The name describes the result: GetFile in the Claude Files API, `GET /v1/files/{file_id}`, returns the file's metadata. Fetching the content is a separate operation, DownloadFile, whose path adds `/content`:

```http
GET /v1/files/{file_id}
GET /v1/files/{file_id}/content
```

The first line gives you information about the file, and the second downloads what is in it. Both take the same `file_id`. Over raw HTTP, send an `anthropic-version` header (for example `2026-10-21`) and your API key. The Files API is out of beta, so a beta header is not needed.